**How to put together an Agent Skill**

An Agent Skill is a folder of instructions, scripts and reference files that a compatible agent can discover and load when a task calls for it. These steps follow the format Anthropic described on January 22, 2026.

**1. Create SKILL.md.** Every skill must have this file, and it is the only one required. It opens with YAML frontmatter, a metadata block between `---` lines, and continues with Markdown instructions for the agent to follow. The frontmatter needs two fields, `name` and `description`:

```
---
name: brand-style-guidelines
description: Anthropic's official brand colors and typography…
---
```

**2. Choose a valid name.** Keep it to 64 characters or fewer, drawn only from lowercase letters, numbers and hyphens. XML tags are not allowed, and neither are the reserved words "Anthropic" and "Claude."

**3. Write the description.** It cannot be empty, may run to 1,024 characters at most, and must have no XML tags. State both what the skill does and when to use it, since the agent matches requests against this text.

**4. Add optional folders if needed.** The open Agent Skills specification defines three:

- `scripts/` holds executable code.
- `references/` holds documentation that the agent loads on demand.
- `assets/` holds templates and other resources.

**5. Store and share it.** Anthropic kept the format simple on purpose, describing files as a universal primitive. A finished skill can go under version control in Git, sit in Google Drive, or be passed around a team. The author need not be an engineer: Anthropic reported that analysts, product managers and domain experts were already writing skills to capture their own workflows.